**Q: My local filesystem MCP server won't start from my TypeScript Claude Agent SDK code. I left the sample path in there for now. Does that matter?**

It does. The path in `args` has to exist for the server to start, so an unchanged sample path fails if that directory isn't on your machine. Replace `/Users/me/projects` with your session's working directory. A local Model Context Protocol (MCP) server is started from a `command` and `args` entry in `mcpServers`:

```typescript
import { query } from "@anthropic-ai/claude-agent-sdk";

for await (const message of query({
  prompt: "List files in my project",
  options: {
    mcpServers: {
      filesystem: {
        command: "npx",
        args: ["-y", "@modelcontextprotocol/server-filesystem", "/Users/me/projects"]
      }
    },
    allowedTools: ["mcp__filesystem__*"]
  }
})) {
  if (message.type === "result" && message.subtype === "success") {
    console.log(message.result);
  }
}
```

The `mcp__filesystem__*` entry permits all of the server's tools.